Priya keeps the books for two small software companies, and both pay for the Claude API. One sends her a single bill each month, while the other forwards a scattered pile of payment confirmations. She wonders whether one of them is missing paperwork.

Neither is. Anthropic issues two kinds of billing documents for Claude API and Console usage, and the type depends on how the organization pays. An organization on a paid usage contract receives usage invoices, which total its usage and arrive from Stripe at the end of every calendar month. An organization on prepaid billing receives credit purchase receipts instead, one for each time it buys usage credits. Priya's first client is on a contract and her second prepays, so she files invoices for one and receipts for the other.